# Comparing the Two Tool Groups of the Productboard Connector

The Productboard connector for Claude links Claude to Productboard, a product management platform. Its Claude marketplace listing names 24 tools, of which 13 start with `documents_` and 11 start with `entities_`. The listing gives names only, so the groupings below follow what the names indicate.

**Reading and searching.** Both groups have tools for fetching and for searching. On the document side these are `documents_get_document` and `documents_search_product_documents`. The entity side has `entities_get_entities` for retrieval and two search tools, `entities_search_entities` and `entities_hybrid_search`.

**Guides.** Each group includes one tool with "guide" in its name: `documents_get_document_guide` and `entities_get_entities_guide`.

**Making changes.** Documents have separately named tools for creation and editing: `documents_create_document`, `documents_edit_document` and `documents_replace_document_content`. For operating on entities, the listing shows `entities_entity_operations`.

**Structure.** Two entity tools are named for how entities connect to one another: `entities_get_entity_relationships` and `entities_describe_entity_hierarchy`.

**Fields and portals.** These appear only under the `entities_` prefix, in four tools:

- `entities_list_entity_field_names`
- `entities_list_field_options`
- `entities_manage_field_options`
- `entities_list_portals`

The arithmetic for the entity group is seven tools for retrieving, searching and operating on entities plus these four, for a total of 11. The six document tools named above are part of the 13 in their group; the other seven cover comments, mentions and the organizing of items.